Deploying the Claude Desktop `.pkg` over an earlier Mac install in a third-party (3P) deployment has three steps:

1. Send a `GET` request to `https://claude.ai/api/desktop/darwin/universal/pkg/latest/redirect` without following the redirect, and read the version number in the `Location` header.
2. Wait until that version is 7.37095.0 or later and at least as new as the app on the Mac.
3. Use your MDM (mobile device management tool) to deploy the `.pkg`, without repackaging it, while Claude Desktop isn't running.